**Routing to an MCP server outside the RFC 1918 ranges**

An MCP server whose address lies outside the RFC 1918 private ranges isn't covered by the default allowed ranges of a Claude Enterprise MCP tunnel proxy. Allow it with the tightest range that contains the address. Once you write your own list, the RFC 1918 default no longer applies, so servers that relied on it need their ranges listed explicitly too. The list is the proxy setting `upstream.allowed_ips`, shared by all routes.